When can a client stop treating live agent text as in progress? In Claude Managed Agents (beta), where event deltas preview a response during generation, there are two answers. Normally the complete, buffered version of the event shows up with the same `id` that the preview carried. If the turn fails or gets interrupted, that version may not come at all, so the client also watches for the end of the model request. That marker is `span.model_request_end`, which is still delivered in those cases and after which the request's previews get no more deltas.